**Q: Our admin turned on `--release-idle-session-min` for our Claude Code self-hosted runners. If I go to lunch and my session gets released, I can just send a message and everything's where I left it, right?**

Only partly. That flag makes a runner release any session that stays idle for the set number of minutes. A released session does resume at its next message, so you can carry on with it. It comes back without the work it hadn't pushed, though.

Have the session push anything you want to keep before you step away for longer than the idle limit. Operators should set that limit longer than the pauses people normally take mid-task. This applies to self-hosted environments, in public beta on Team and Enterprise plans.